Lucía, a freelance front-end developer working inside a client's organization, tells the help desk that all the places she installs Claude Code plugins from have vanished from her setup. The technician wants to know whether they were cleared in one step.

The Claude Compliance API activity feed records a `claude_code_user_marketplaces_updated` activity when a user's Claude Code plugin marketplace selections are updated on Anthropic servers:

```
GET /v1/compliance/activities?activity_types[]=claude_code_user_marketplaces_updated
```

Its required boolean `deleted_all` is true when all of the user's marketplace selections were removed in one request. If it is false, the technician can read the optional `keys_deleted_count` for the number of selections removed and `keys_written_count` for the number added or whose source changed. The required `actor` field shows who made the change.